# Worked example: summarizing a long debugging stretch in Claude Code

A developer's Claude Code session opened with detailed instructions, then ran through many verbose debugging turns. She wants more room in the context window while keeping the opening instructions as written.

She runs `/rewind`, and the rewind menu lists her prompts. She selects the one where debugging began. Two summarize actions are on offer. **Summarize from here** compresses the conversation from the selected point forward, and **Summarize up to here** compresses what came before it while keeping later messages intact. The first fits her case.

To steer the summary, she highlights **Summarize from here** with the arrow keys. Where the row reads **add context (optional)**, she types:

```
Keep the failing test names and the root cause
```

Then she presses `Enter`. Had she picked the option with its number key, Claude Code would have summarized immediately, with no instructions.

Afterwards she sees a **Summarized conversation** marker in the place of the compressed messages. The prompt she selected is back in the input field, where she can edit it or re-send it. The other action behaves differently here: **Summarize up to here** would have shown the same marker but left her at the end of the conversation with an empty input.

Her files on disk are exactly as they were, because summarizing does not touch them. The original messages also remain in the session transcript, so Claude can still reference the details of the debugging turns.